**What Access Transparency is, and whether it can be switched off**

*While setting up Enterprise Frontier Safeguards for our customers I keep seeing "Access Transparency". What is it, and can I try it on a workspace and disable it afterwards?*

Access Transparency is a Compliance API record of access to your data by Anthropic personnel. It isn't something you can trial and then undo: for platforms that offer Enterprise Frontier Safeguards (EFS), it turns on permanently. It does so for one workspace at a time, in the organization that carries your customers' traffic.

These rules hold on Claude Platform, on Claude Platform on AWS, and on Claude Models on Google Cloud (Anthropic managed). Where they differ from the general Access Transparency rules, the rules for platforms offering EFS take precedence.